"Building with the Claude API," a Claude Academy course, teaches tool functions by implementing three of them. A tool function is a Python function that Claude can call when it needs additional data or needs to take an action. The three examples are a tool that gets the current date and time, a tool that adds a duration to a date, and a tool that sets reminders. The date and time tool is built first.